Minimal infrastructure is one of the needs that Claude Managed Agents (beta) is meant for. The product supplies the harness and infrastructure for running Claude autonomously, so you do not build your own agent loop, your own tool execution layer, your own sandbox or your own runtime. Developers who do want to write the loop themselves use the Messages API instead.